**Making a hard length cap hold**

Some applications can't accept a reply that is even slightly too long, and Claude Opus 5.6 sometimes exceeds a word or character maximum by a little. For strict caps only, the system prompt can say: aim for about 70% of the maximum; stay just under it when editing the user's text or writing for a form or application; apply a per-request limit to that reply alone and a conversation-wide limit until the user wants something longer; exceed the limit before omitting safety information. With this word-limit text, nearly all replies fit in Anthropic's testing, most about 20 percent under, though safety content can still run over.